An engineer on a travel-booking chatbot finds that debug logging printed a Microsoft Entra token from an AKS pod into a shared log. The pod trades such tokens for Claude API access, and the team had recently widened the token lifetime that Anthropic accepts.

With Workload Identity Federation, the response to a leaked Entra token is to disable the federation rule, the record that matches token claims and targets an Anthropic service account.

Two settings shape the exposure. The federation issuer's `max_jwt_lifetime_seconds` is the longest Entra token lifetime that is accepted, and the higher it is, the longer a leaked token remains exchangeable. The rule's match on `oid`, the claim holding the managed identity's object ID, is the other. Matching it tightly restricts which identities are able to exchange a token.